Deciding where a setting belongs is a common question when wiring GitHub into Claude Managed Agents. The choice of environment, the vault IDs that supply the GitHub MCP credential and the repository to mount are all given when a session starts, through `client.beta.sessions.create`. The model (for example `claude-opus-5-6`), the GitHub MCP server declaration and the tool list are part of the agent definition, which the Python SDK creates first with `client.beta.agents.create`.